A high school teacher on Claude Pro wanted to draft a term's lesson plans with Claude Fable 5.2 and expected it to count against his subscription like his usual chats. On Pro plans and on standard seats on Team plans, it doesn't. Claude Fable 5.2, Fable 5.1, and Fable 5 aren't included in those plans' usage limits, apart from the limited-time launch offers that followed the Fable 5.2 release.

What he needs is usage credits, the pay-as-you-go way to pay for usage beyond what a plan includes. There is no included portion to spend first: outside the launch offers, Fable models run on credits from the start on these plans.